A developer maintains a desktop note-taking app written in Rust. The rest of the app makes its encrypted connections through the library that comes with the operating system, and he wants the new summarize button, which calls Claude, to do the same. He is considering dropping the SDK and writing his own HTTP layer to get that behavior.

A single switch in the Anthropic Rust SDK handles it. TLS is the protocol that encrypts these connections, and the SDK ordinarily uses rustls for it. The `native-tls` feature makes the SDK use the system's TLS library in place of rustls. It is one of the crate's Cargo features, which are optional and turned on by name:

```bash
cargo add anthropic --features native-tls
```

He can then keep the SDK's async calls and typed requests and responses. The Rust SDK is in beta.